On a hobby forum for woodworkers, a PHP plugin asks the Claude API to summarize long threads. Whatever goes wrong, members see the same blank box, and the maintainer wants to tell a dropped connection from a malformed request.

The Anthropic PHP SDK raises a distinct exception for each, and the classes live in a dedicated namespace, `Anthropic\Core\Exceptions`. The 429 class, for example, is written in full as `Anthropic\Core\Exceptions\RateLimitException`.

| Failure | PHP class |
|---|---|
| 400 | `BadRequestException` |
| 401 | `AuthenticationException` |
| 403 | `PermissionDeniedException` |
| 404 | `NotFoundException` |
| 422 | `UnprocessableEntityException` |
| 429 | `RateLimitException` |
| 500 and above | `InternalServerException` |
| Network failure | `APIConnectionException` |

`APIStatusException` and `APIException` are the base classes. For the plugin, catching `Anthropic\Core\Exceptions\APIConnectionException` identifies the dropped connection, and catching `Anthropic\Core\Exceptions\BadRequestException` identifies the malformed request.